**An organization's Chrome policy and a custom base URL**

Users who run Claude Code with `ANTHROPIC_BASE_URL` set came under one of their organization's policies through a change in version 2.1.359, released January 5, 2027. The release made the feature obey the organization's policy for it in setups where that variable has a value. The feature, and the policy named after it, is Claude in Chrome.